**`platform: eks` in the `cma-sandboxes` chart**

With `platform: eks`, the `cma-sandboxes` Helm chart for self-hosted Claude Managed Agents sandboxes registers the `gvisor` RuntimeClass against your sandbox node group. You create that group yourself, with gVisor's `runsc` installed and registered as a containerd handler named `runsc`, and you label and taint it `cma.anthropic.com/sandbox-node=true`. EKS also needs the upstream Agent Sandbox controller with its extensions, plus a CNI that enforces NetworkPolicy: the VPC CNI with network policy enabled, or Cilium.

```yaml
platform: eks
```